**With EFS on, can someone at Anthropic still read our flagged prompts?**

*We're evaluating Enterprise Frontier Safeguards. I assumed anything the monitoring flags goes to an Anthropic reviewer. Is there a switch I need to flip?*

That assumption doesn't hold for Enterprise Frontier Safeguards (EFS), the beta Zero Data Retention offering for eligible organizations. With EFS, Anthropic Human Review is always off, so you have nothing to disable. Your traffic is still checked by Anthropic's automated safety monitoring, a set of automated systems that look for patterns of misuse across many requests. No person sees your content during that check. Under EFS, those systems analyze data stored in your own cloud account, and people at your organization review any findings.